**`/law-student:bar-prep-questions [subject]`**

`/law-student:bar-prep-questions [subject]` is the bar exam practice skill of the Law Student Plugin in Anthropic's claude-for-legal repository. It produces questions in either MBE (Multistate Bar Examination) or essay form. The skill is jurisdiction-aware, handling UBE (Uniform Bar Examination), NextGen and state-specific exams, and it flags the majority/UBE rule versus the rule in the student's own state.

```
/law-student:bar-prep-questions [subject]
```